**What is a Claude Tag session with a null thread_id?**

*While listing sessions in the Compliance API I noticed one for our channel where `thread_id` is `null`. It doesn't name my thread, so I figured I could skip it.*

Skipping it may leave the thread's messages behind. When the `slack` field has `thread_id` set to `null`, the session belongs to an entire channel or direct message. Such a session can hold messages from threads there and can reply in them, without ever naming those threads. Getting your thread's messages out of it means deleting that session as well, and doing so removes its work in every thread, including ones you weren't targeting. Session deletion is a beta endpoint for Enterprise organizations with the Compliance API enabled, and it can't be undone.